**Telling where a leftover srt allow sits**

To learn whether a leftover allow written by Anthropic Sandbox Runtime (srt) on Windows (alpha) sits directly on an object or was handed down from a directory above and could not be removed, read the item's `entry` field: `explicit` means the former, `inherited` the latter. A second field separates the two kinds of item that carry it. For a `staleAllow` item, a path that has left the profile grant, `protectedExclusion` is `false`. For a protected path left readable by srt's entry it is `true`; such paths are listed under `unprotected` and come first in the `profile_exclusion_unprotected` warning.